**Computer use in Claude Code on Team and Enterprise plans: questions and answers**

*We're on a Team plan. Did I hear right that Claude Code can operate apps on the computer for us now, and has everyone got it already?*

You heard right about the feature, but it may not have reached your organization yet. Anthropic's Claude changelog entry of December 4, 2026 announced that computer use in Claude Code had entered beta on Team and Enterprise plans. Computer use is the capability through which Claude clicks and types in desktop apps that you approve. The entry described the beta as rolling out gradually to eligible Team and Enterprise organizations, so being on one of those two plans did not mean having it on the day of the announcement.

*I'm pretty new to all this. A colleague mentioned "computer use" in Claude Code, and I pictured Claude roaming through every program on my laptop. What does it actually do?*

Computer use in Claude Code lets you direct Claude to click and type in desktop apps, and it covers the apps that you approve. Two parts of that description correct the picture you had: you give the direction, and the desktop apps Claude works in are the ones you have approved. Anthropic announced the feature for Team and Enterprise plans on December 4, 2026 as a beta, with a gradual rollout to eligible organizations on those plans.

*Windows terminal: supported for computer use in Claude Code?*

The terminal option is listed for Mac only. Anthropic's December 4, 2026 announcement of the beta for Team and Enterprise plans names two places where computer use in Claude Code, meaning Claude clicking and typing in desktop apps you approve, works. One is the Code tab in Claude Desktop, on both Mac and Windows. The other is the terminal, or CLI, on Mac. A Windows user therefore goes through the Code tab in Claude Desktop, while a Mac user can choose between that tab and the terminal.

*I administer our Enterprise organization. My understanding is that letting Claude click and type in desktop apps stays disabled until someone at the top of the org switches it on. Is that correct, and where is the switch?*

That is correct. For Team and Enterprise organizations, computer use in Claude Code is off by default. The people who turn it on are the organization's Owners and Primary Owners, and they do so in Organization settings > Capabilities. Keep in mind that Anthropic announced the feature on December 4, 2026 as a beta rolling out gradually to eligible Team and Enterprise organizations, so eligibility and the timing of the rollout matter along with the setting itself.

*Our Primary Owner enabled computer use for the whole organization a while back. I assume there's a second, separate toggle we have to find before it works in Claude Code?*

No second toggle is needed. When computer use is already on for a Team or Enterprise organization, nothing else has to be turned on for Claude Code, according to Anthropic's changelog entry of December 4, 2026. The step in Organization settings > Capabilities, which Owners and Primary Owners carry out, is for organizations where computer use is still off, its default state. Computer use in Claude Code, where you direct Claude to click and type in desktop apps you approve, was announced as a beta rolling out gradually to eligible organizations.